A retailer's pricing team and warehouse team each run agents whose tools execute on their own servers. They share one Google Cloud project and have a workspace apiece, expecting that split to keep each team's worker out of the other's space.

On Claude Models on Google Cloud (Anthropic managed), workspaces alone don't give that separation. A worker for a self-hosted Claude Managed Agents environment, meaning the process that takes queued work and runs the tools, authenticates with Google Cloud credentials and needs `roles/claude.user` on the project. The role covers every workspace in that project, so the pricing worker's grant reaches the warehouse workspace too.

The boundary has to be drawn at project level. Each team that needs separate access gets its own Google Cloud project, and that also means its own Anthropic organization. The retailer would set up two projects and grant each worker its role only in its team's project.